An admin at a fitness-tracker company notices a new entry in the Claude Console that nobody remembers creating. It appeared the day a mobile engineer started using Claude Code, and more engineers keep showing up in it as members.

This is the Claude Code workspace. A workspace organizes API usage within a Claude Platform organization. When a member first signs in to Claude Code with their Claude Console account, Anthropic automatically creates a workspace named Claude Code in the organization and adds that member. Every subsequent member who signs in to Claude Code is added the same way.

Its purpose is to keep Claude Code traffic separate from other API workloads, such as the company's in-app coaching feature. The admin does not need to build a workspace for this traffic or enroll engineers one at a time, since signing in with a Console account handles both steps.